**Keeping the function and the sandbox on the same worker API**

Code in the Vercel self-hosted sandbox quickstart from anthropics/claude-quickstarts runs in two separate places: a Vercel Function that handles the webhook, and a Vercel Sandbox where a runner serves the managed-agent session. The worker API in the sandbox needs to agree with the API the function was built against. The quickstart gets that agreement by using one SDK version range on both sides: the function and the in-sandbox `npm install` each use `@anthropic-ai/sdk ^1.0.0`.